A click in the Claude Messages API computer toolset lands on the (x, y) pixel coordinate given in `coordinate`, and without that field it lands at the cursor's current position. The button and the number of clicks decide the action name. For the left button, one click is `left_click`, two are `double_click` and three are `triple_click`. The right button uses `right_click`, and the middle button uses `middle_click`.